Every pull request in Lena's repository gets style remarks from an automated account called `my-lint-bot`. She has been copying each remark into her Claude Code session so that Claude can fix it.

Claude Code's `/ship` and `/steward` commands can read those comments directly. Both have Claude work on a pull request's feedback and failing checks, and both accept a plus sign followed by a bot's name, which makes Claude also read that bot's comments:

```
/steward +my-lint-bot
```

With `/ship` and an effort level, the level comes first, as in `/ship low +my-lint-bot`. If Lena restarts later with `/steward`, she names the bot again.

Comments can lead Claude to run commands and push, so she should add only bots that she trusts. Filtering by author isn't a security boundary.